**I'm new to MCP and would love to help out, but I don't know anybody or what needs doing. What are my first steps?**

Begin on Discord. Model Context Protocol (MCP) contributors discuss the protocol there, and the project's working groups and interest groups are represented in that space.

Next, pick the working group or Discord channel that covers your area, and use `#general` when nothing matches. Every group has a page naming its leads, so you can see who to talk to. Post in the group's channel what you would like to work on.

If you have no task in mind for the specification repository (github.com/modelcontextprotocol/modelcontextprotocol), read through its open issues or ask in the group's channel what needs doing.